A piano teacher keeps her income and spending in a spreadsheet and has no accounting or payment tools connected. She wants a three-month cash outlook and wonders whether her file needs reformatting.

The cash-flow-snapshot skill in Anthropic's Small Business plugin accepts a CSV upload when no connector is live and parses it as income/expense tabular data. It needs four columns: date, amount, type (income or expense) and description. Naming is flexible, so her headers do not have to use those exact words. If the columns are ambiguous, for instance two that could each be the date, the skill tells Claude to show her the header row and ask her to confirm the mapping.